**Glossary: five names you meet in the Anthropic C# SDK**

These identifiers belong to the official `Anthropic` C# SDK for the Claude API and to its platform packages on NuGet.

**`GoogleCloudClientOptions`.** This optional value configures `AnthropicGoogleCloudClient`, the beta client in `Anthropic.GoogleCloud` for Claude Models on Google Cloud (Anthropic managed). It carries `WorkspaceId`, which can come from the `ANTHROPIC_GOOGLE_CLOUD_WORKSPACE_ID` environment variable instead. The other beta client with a workspace ID, `AnthropicAwsClient` for Claude Platform on AWS, holds `WorkspaceId` on the client itself or reads `ANTHROPIC_AWS_WORKSPACE_ID`.

**`Handlers`.** Middleware goes here when the client is created. Because the SDK offers no logging option, request logging is done by writing a middleware with `Handler.Create()` and placing it in `Handlers`.

**`HttpResponse`.** Binary-response methods return this type. Such methods serve API content that shouldn't necessarily be parsed, such as non-JSON data. One example is `client.Files.Download`, which is called with a `FileDownloadParams` from `Anthropic.Models.Files` whose `FileID` names the file:

```csharp
FileDownloadParams parameters = new() { FileID = "file_id" };
var response = await client.Files.Download(parameters);
```

**`MantleAwsClientOptions`.** This config object is accepted, but not required, by `AnthropicBedrockMantleClient`. That client ships in `Anthropic.Bedrock` and targets the `bedrock-mantle` endpoint of Amazon Bedrock.

**`RawMessage`.** A call prefixed with `WithRawResponse`, such as `client.WithRawResponse.Messages.Create(parameters)`, returns a raw response instead of a deserialized class. Its `RawMessage` property gives access to the underlying `HttpResponseMessage`.